Nothing prints while the deploy runs in a ferry operator's release script. The developer calls the deploy function directly inside the loop that reads the agent's events, so the loop can't move on until the function returns.

With async tools in Claude Managed Agents (beta header `managed-agents-2026-04-01`), the tool belongs in a thread. This Python case selects the call by tool name, hands the call's ID and input to a thread, and sends a follow-up request:

```python
for event in stream:
    match event.type:
        case "agent.custom_tool_use" if event.name == "deploy":
            threading.Thread(target=deploy, args=(event.id, event.input)).start()
            send_message("While that runs, draft the release note.")
```

`deploy` is the developer's function that does the work and sends the `user.custom_tool_result`, and `send_message` posts a `user.message`. The loop is then free to read more events. This code skips the permission check, so it suits only tools on `always_allow`.